**`read_write`: grant it to writers only**

`read_write` is the access level for Claude Managed Agents sessions that add memories to a memory store (beta). A session that merely consults shared reference material has no need for it. Restricting write access to the sessions that really create new memories has a practical benefit: it becomes easier to track where the store's growth is coming from, which helps in staying under the 10,000-memory limit.